Connection metadata is visible to Cloudflare and payloads are not. That split arises because the encryption layer called inner TLS ends at a proxy in your own network, with a certificate nobody else holds, while Cloudflare supplies the network that carries the traffic. Encryption in transit is a separate matter from retention eligibility: the feature does not qualify for zero data retention (ZDR). Both statements describe MCP tunnels on Claude Platform, the research preview for calling private Model Context Protocol servers.